Three Claude features use a single model list: mid-conversation system messages, mid-conversation tool changes and turn-scoped (`clear_at`) system messages. The list is Claude Opus 4.8, Opus 5, Opus 5.5, Opus 5.6, Sonnet 5.5, Sonnet 5.6, Haiku 5.5, Fable 5, Fable 5.1, Fable 5.2, Mythos 5, Mythos 5.1 and Mythos 5.2. Claude Sonnet 5 is excluded from all three. Tool changes and `clear_at` are betas, and individual platforms such as Amazon Bedrock may narrow the list further.